Nadia runs the backend relay that her company's iPhone app uses to reach Claude. The relay passes along only an allow-list of headers, and the mobile team has just said they're adding backup models for declined requests.

The app uses `ClaudeForFoundationModels`, the beta Swift package for Apple's Foundation Models framework (OS 27 betas), with `.proxied` authentication. In that mode the relay at `baseURL` adds the credential server-side and the app ships no key:

```swift
ClaudeLanguageModel(
  name: .sonnet5,
  auth: .proxied(headers: ["X-App-Token": "..."]),
  baseURL: URL(string: "https://api.yourapp.com/claude")!
)
```

The backup models are set with the `fallbacks:` parameter of `ClaudeLanguageModel`, which has the API retry a declined request on other models. Fallbacks need the `anthropic-beta` header, so with `.proxied` the relay has to forward it. Nadia adds `anthropic-beta` to her allow-list before the mobile team ships.